A garden-planning agent running on Claude is supposed to consult a frost-dates file, call a soil-lookup tool and record each plot's history in a memory store. Its developer has assumed all three are connected because the eval finishes without complaint.

Before any score is trusted, the `/claude-api hillclimb` workflow for iterating on a Claude app against a fixed eval calls for a one-off probe. The probe proves that whatever the score depends on takes effect end-to-end, whether that is a memory store the agent writes to, a tool it should call or a file it should read.

For the plot history, write a value and read it back through the same path the eval uses. For the soil lookup, confirm that the tool actually appears in the agent's tool list. The frost-dates file also needs a probe showing it takes effect.